**The first transfer decides where brought-over courses count**

For a course that a member carried into Claude Academy from the previous course site before enrolling in it on Claude Academy, what matters is the sign-in at their first transfer. The enrollment belongs to whichever organization or personal account was in use at that moment. Courses arriving afterward can also count toward your organization, and so show up in the Admin API's enrollment list, if any course in that first transfer counts toward it. The previous site is Skilljar.